# Troubleshooting Claude Code on Claude Platform on AWS

Claude Platform on AWS is the Anthropic-operated Claude API with AWS authentication and IAM access control. Begin any diagnosis with `/status` inside Claude Code. Nothing confirms faster whether this provider is being targeted, and the output lists the resolved provider plus any explicitly set workspace ID, region, base URL override and auth-skip setting.

**Traffic keeps going to `api.anthropic.com`.** The likely cause is that `CLAUDE_CODE_USE_ANTHROPIC_AWS` is unset or not truthy. Give it the value `1` and recheck `/status`. If `CLAUDE_CODE_USE_BEDROCK` or `CLAUDE_CODE_USE_FOUNDRY` is set as well, that provider takes precedence.

**Requests fail with a missing-workspace error.** `ANTHROPIC_AWS_WORKSPACE_ID` is probably unset or empty. The ID is mandatory on every request and is not derived from your AWS credentials. Find it in your Claude Platform on AWS setup and export it before Claude Code starts:

```bash
export ANTHROPIC_AWS_WORKSPACE_ID=wrkspc_01ABCDEFGHIJKLMN
```

**Every request returns `403 Forbidden` or `AccessDenied`.** The IAM principal that Claude Code resolved most likely has no permission to invoke the Anthropic service in your workspace. Inspect the role attached to your AWS profile, or to the runner that launched Claude Code. It needs the `aws-external-anthropic` actions and also the AWS STS actions that API calls require.

**The same errors appear with a workspace API key set.** `ANTHROPIC_AWS_API_KEY` overrides SigV4 signing with AWS credentials, and the principal that uses the key additionally needs `aws-external-anthropic:CallWithBearerToken`. Regenerate a stale key in the AWS Console under **Claude Platform on AWS → API keys**, or unset the variable to fall back to your AWS credentials.